**Q: I run our company's Claude Team account, and people are telling me they can't find the 1Password option. What do I need to switch on?**

1Password for Claude is off by default for Team and Enterprise organizations, and the switch sits in the Claude in Chrome admin settings. To enable it:

1. Sign in to Claude with an Owner or Primary Owner account.
2. Go to **Organization settings > Claude in Chrome**.
3. Toggle on **Enable for your team**, if it isn't on already.
4. Toggle on **Password managers**.

Look for that last label, which says **Password managers** rather than 1Password. The integration is in beta, and it works for people using Claude Desktop on macOS with Claude in Chrome.